**I've been looking at Nimbus Land on the Claude marketplace, and I assumed it was only a connector with nothing else bundled in. Is that right?**

No, the connector is one of three parts. According to its marketplace listing, the Nimbus Land plugin, which has Claude put an artifact, page or project online when you say "Deploy this to Nimbus Land", is made up of the Nimbus Land connector, a skill and a card. The skill tells Claude how to use the connector. The card shows each deploy as it happens, and the listing names Claude Code as the place where that card appears.